**What's a sensible way for a plugin hook to react when its settings file is gone or broken?**

The plugin-settings reference in the plugin-dev toolkit for Claude Code recommends failing gracefully instead of crashing, and it treats the two cases separately. A missing `.claude/plugin-name.local.md` file is not an error, since the plugin is simply not configured, so the hook exits with status 0. An empty critical field means the file is corrupt: the hook prints "Settings file corrupt" to stderr, removes the file and also exits 0.

```bash
if [[ ! -f "$FILE" ]]; then
  exit 0  # No error, just not configured
fi

if [[ -z "$CRITICAL_FIELD" ]]; then
  echo "Settings file corrupt" >&2
  rm "$FILE"  # Clean up
  exit 0
fi
```